**Q: How do I tell Claude which part of a plot I mean in Claude Science? Typing "the cluster in the upper left" gets old, and I usually have four or five fixes at once.**

Point at it and leave a comment. Open the figure and click the part you want to ask about or change, or drag across an area of it, then write your comment. Clicking a part and commenting works for tables and notebook files too, while dragging across an area is for figures.

Two buttons control delivery. **Send** passes the comment to Claude right away. **Queue** collects several comments so they go together, which suits your batch of fixes. On Team and Enterprise plans, comments need **Artifacts** turned on.